`adaptive` belongs to the set of thinking types on the Claude API, and it is absent from the effort levels. Thinking is the work Claude does before answering, while effort sets the tokens spent on a whole response. When thinking is adaptive, the choice of whether to think at all rests with Claude, and Claude makes that choice anew for every request.